**Q: I've collected a pile of notes on deals we won and lost. How does the competitive-brief skill in Anthropic's product-management plugin say to start making sense of them?**

The competitive-brief skill, part of the product-management plugin in the GitHub repository anthropics/knowledge-work-plugins, gives several steps for win/loss analysis, which is the study of why deals are won or lost. Track the reasons over time and check whether the patterns are changing. Segment the deals by type: enterprise vs SMB, new business vs expansion, and industry vertical. Then identify the top 3-5 reasons for wins and losses. With your notes, that means tagging each deal with its date, its type and its reason, and then ranking the reasons.